**pytest markers in the Browser Use Demo test suite**

Markers are labels on tests that pytest selects with the `-m` option, and the Browser Use Demo test suite in Anthropic's claude-quickstarts repository can be filtered by them. The `integration` marker picks out only the integration tests, its negation `"not integration"` excludes them, and the `asyncio` marker picks out the async tests.

```bash
# Run only integration tests
pytest -m integration

# Run tests excluding integration
pytest -m "not integration"

# Run async tests
pytest -m asyncio
```